One downtime event shows up in both the maintenance record and the historian, a few minutes apart. The maintenance planner who is walking through setup of Claude for Manufacturing says all the clocks are fine and would like the gap treated as zero.

The time-configuration reference of the plugin's `onboarding` skill advises against that. It reads a skew of minutes, as opposed to whole hours, as genuine clock drift on a machine or server, and it holds that a real clock drift is worth surfacing to the plant's IT. Changing the measurement to match the user's assertion, it says, "throws away the only signal there is." A misaligned timestamp raises no error and looks like a valid value, so the measured skew is what reveals it. Claude is therefore told to report the observed skew and point the planner to IT.